When estimating cost from a token count taken ahead of a Claude API call, keep in mind that part of the count might never be charged. Billing covers the developer's content alone. Any tokens that Anthropic added automatically for system optimizations are excluded from the bill, even if they were included in the `input_tokens` total. These are known as system-added tokens, and they might show up in results from the token counting endpoint, `messages/count_tokens`.